**I'm new to this. I assumed the brief skill in Canva Design Skills - Automations.app writes up a summary after a design is finished. Is that how it works?**

It works at the other end of the process. The canva-design-brief skill is for the stage before a Canva design is built. Automations.app, the plugin's maker, describes it in the Claude marketplace as "Clarify the audience, objective and deliverables before building a Canva design." It settles three questions up front: who the design is for, what it should achieve, and what has to be delivered. If you already have a design and want it assessed, the same plugin includes canva-design-review, which reviews a Canva design with specific, prioritized and actionable feedback.